**Uploading files and adding conversations in Revenue Accelerator**

Uploading a file to Zoom Revenue Accelerator and creating a conversation there fall under different OAuth scopes, per the Zoom plugin's `granular-scopes.md`. The three upload endpoints, "Upload IQ file", "Upload iq multipart file" and "Initiate and complete a multipart upload", take the first pair below. Adding a conversation takes the second pair, whether it comes from a file ID or download URL or from a meeting record URL or meeting UUID.

```
zra:write:file           zra:write:file:admin
zra:write:conversation   zra:write:conversation:admin
```